Halfway through a long Claude Code session, an engineer at a conservation nonprofit switched from one grant's code to another. The developer of the grant report expected to see both codes and finds only the second.

The Compliance API, for Claude Enterprise organizations, reports one set of tags for a local session (one running on the user's machine). The `tags` object holds what was sent with the session's latest retained Claude API call. It reflects that call only, and a changed tag appears only after the session's next call.

An empty object also needs care in the report. `tags` is `{}` in cases such as these:

- The latest call had no tags or was made in a claude.ai project.
- The session's organization isn't eligible for tags.
- The session's organization uses a customer-managed encryption key.

A `{}` therefore doesn't prove that the engineer forgot to tag the work.